**Q: My lead asked me to "read the Claude 4.5 system card" before our planning meeting. Which one is that?**

Ask which model your lead means, because version 4.5 has three system cards, one for each model. A system card is Anthropic's detailed documentation of a Claude model.

| Model | System card |
|---|---|
| Claude Haiku 4.5 | https://www.anthropic.com/claude-haiku-4-5-system-card |
| Claude Sonnet 4.5 | https://www.anthropic.com/claude-sonnet-4-5-system-card |
| Claude Opus 4.5 | https://www.anthropic.com/claude-opus-4-5-system-card |

The three addresses differ only in the model name. If the meeting is about choosing among the Claude 4.5 models, plan on reading all three documents, and if it concerns only one of them, that model's card is the one to open.